**Q: How do I get the environment key into Kubernetes for my Claude Code self-hosted runners without leaving it in my shell history?**

Go through a temporary local file. Create the namespace first, then open the file for input:

```bash
kubectl create namespace claude-runners
(umask 077 && cat > ./environment-secret)
```

Paste the value you got from the admin UI's **Copy environment key** step, press Enter, and finish with Ctrl-D. Because the key is pasted as input and never typed into a command, history doesn't record it. Now build the Secret from the file:

```bash
kubectl create secret generic claude-runner-environment-secret -n claude-runners --from-file=environment-secret=./environment-secret
```

Delete the local `./environment-secret` file afterward. Self-hosted environments are in public beta on Team and Enterprise plans.